**Cleaning up later deliveries after a rewrite**

A developer of a CI dashboard assistant is flattening a Claude Messages API conversation so that each test run has a single answer. She has already replaced every "tests running" placeholder with the real outcome. The history still contains the messages that delivered those outcomes later on.

Those are late results: `tool_result` blocks that follow an earlier result of the same call. When async tool calls are turned into ordinary calls with one final result each, they have to go:

- Remove each call's late results from `messages`.
- Drop any `user` message that this leaves empty.
- If `messages` then end with a response from Claude, add a `user` message after it.

In her conversation, the last `user` message held only a late test result. Removing the result empties the message, so she drops it. Claude's response is now last, and she appends a new `user` message.